# Three Horizons in Cognition's View of Software Engineering

In a Q&A with Anthropic, Scott Wu (CEO) and Walden Yan (co-founder and CPO) of Cognition, the company behind the AI software engineer Devin, spoke about changes at different distances in time. Their remarks can be laid out in order, from what was already happening to the most distant aim.

**Already under way.** Writing code has become much easier with AI. Wu said one effect is that people begin to look at every other part of the software process and ask how to optimize it.

**Coming "pretty quickly."** Wu forecast a stage in which builders work from specs and diagrams of what they want their product to be, with English able to serve as the source of truth for how software gets built. He said this matters because many more people will have the chance to make software of their own.

**"Pretty soon."** To describe the feeling of this change, Wu repeated a line of Yan's that he said he has always loved: "for so long we've all been living in survival mode of Minecraft, and pretty soon we're going to be in creative mode." Wu's own verdict was that it feels like living in "the golden age of software engineering."

**Far out.** Yan placed his vision furthest away. He pictured Devin going beyond the role of an IC engineer (an individual contributor): people would give it much higher-level goals, and Devin would devise its own tasks and spin up an engineering team of its own to carry them out.